Can two teams share one self-hosted Claude Managed Agents server with a secret manager and still be unable to reach one another's vault credentials? No. Whatever the server stores for either team sits under the same name prefix, and a single identity reads that entire prefix. The separation has to happen at the deployment level: one deployment per team, each running under its own identity and each with its own key vault or its own `prefix` value in `secret_store`.